**Q: I've shipped plenty of real-time apps, but this is my first Zoom Video SDK build on Windows. How should I model participant and stream state?**

The partner-built Zoom plugin in anthropics/knowledge-work-plugins gives three rules in the event/state handling step of its Video SDK Windows preflight runbook. Keep participant state keyed by user/session IDs. Reconcile the subscribe and unsubscribe transitions for video, audio and share streams. Finally, treat reconnect events and device-change events as first-class state transitions. The same runbook says in its first check that UI and state should be driven by session events rather than meeting semantics, and these three rules are what it asks you to confirm about handling those events.